**Self-test: five questions on Claude Platform tools, with answers**

**Questions**

1. Sort these tools into two groups and name the criterion: `web_fetch`, `text_editor`, `tool_search`, `bash`, `code_execution`, `web_search`, and a user-defined `get_weather`.
2. A colleague argues that `text_editor` needs no code on your side because Anthropic wrote its schema. Is that right?
3. A request lists web search as its only tool. How many Messages API requests does it take to receive cited search results?
4. Where does the setting go that asks Claude for no more than one tool call in a turn?
5. Which feature connects Claude to a Model Context Protocol (MCP) server?

**Answers**

1. The criterion is where the code runs. Server tools run on Anthropic's infrastructure: `web_fetch`, `tool_search`, `code_execution` and `web_search`. Client tools run in your application: `text_editor`, `bash` and `get_weather`.
2. No. An Anthropic-defined schema does not make something a server tool. For `text_editor`, as for `bash`, your application carries out the operation and reports the outcome in a `tool_result` block.
3. One. In the Python SDK, pass `tools=[{"type": "web_search_20260209", "name": "web_search"}]` to `client.messages.create`, for example with `model="claude-opus-5-6"`. The search runs on Anthropic's side, and the cited results are part of the response to that request.
4. It goes inside `tool_choice`: `{"type": "auto", "disable_parallel_tool_use": True}`. The setting matters because a response can call several tools at once, which is known as parallel tool use.
5. The MCP connector. Building your own MCP client is the other route, and the Model Context Protocol guide at https://modelcontextprotocol.io/docs/develop/build-client explains how.